**Migration note: from pasting a style guide to uploading it once (Claude API, Python)**

A newsletter team sends its editorial guide to `claude-opus-5-6` on every run. The original script never touches the Files API. It reads the file and embeds the contents, together with the instruction, in a `text` block:

```python
client = anthropic.Anthropic()

with open("document.txt") as f:
    text_content = f.read()

response = client.messages.create(
    model="claude-opus-5-6",
    max_tokens=1024,
    messages=[{"role": "user", "content": [
        {"type": "text", "text": f"Here's the document content:\n\n{text_content}\n\nPlease summarize this document."}
    ]}],
)

for block in response.content:
    if block.type == "text":
        print(block.text)
```

That approach is valid for any file that is already plain text, including .csv and .md files. The second route for such files is the Files API, Anthropic's upload-once storage, with the content type set explicitly to `text/plain`:

```python
uploaded = client.files.upload(
    file=("guide.md", open("guide.md", "rb"), "text/plain"),
)
file_id = uploaded.id

response = client.messages.create(
    model="claude-opus-5-6",
    max_tokens=1024,
    messages=[{"role": "user", "content": [
        {"type": "text", "text": "Please summarize this document for me."},
        {"type": "document", "source": {"type": "file", "file_id": file_id}},
    ]}],
)
```

Note the change of name between the two calls. The upload response calls the identifier `id`, and the Messages request expects that same value under `file_id`. The second request would look identical for an uploaded PDF, because the `document` block takes both PDFs and plain text.

The team also keeps a .csv of subscriber counts. Either route above would deliver it to Claude as text to read. When the goal is analysis or a chart, the file should be uploaded for the code execution tool and referenced with a `container_upload` block instead.